**Q: In what order do the summary and my preserved messages go, and does the follow-up call still need the compaction edit?**

For threshold compaction (beta) with `pause_after_compaction`, once the block holds a summary, it goes first in its own assistant message. The last three messages follow: the previous exchange and the current user message. The follow-up call keeps the `compact_20260112` edit. In Python:

```python
messages = [
    {"role": "assistant", "content": [compaction_block]}
] + preserved_messages

response = client.beta.messages.create(
    betas=["compact-2026-01-12"],
    model="claude-opus-5-6",
    max_tokens=16000,
    messages=messages,
    context_management={"edits": [{"type": "compact_20260112"}]},
)
messages.append({"role": "assistant", "content": response.content})
```

`preserved_messages` is `messages[-3:]` with thinking blocks removed from the assistant turn. With async tools, keep your original list instead if a call was still running at the block or a kept `tool_result` answers an earlier call.